A weather-data server built by Tomás labels its log lines "verbose", "warn" and "fatal". He wants to know which severity words the Model Context Protocol (MCP) recognizes.

MCP's `LoggingLevel` type states how severe a log message is, and it has exactly eight values. They map to the syslog message severities specified in RFC-5424:

```ts
LoggingLevel:
  | "debug" | "info" | "notice" | "warning"
  | "error" | "critical" | "alert" | "emergency"
```

None of his three labels is on that list, so Tomás replaces each with a listed value, for example `"warning"` in place of "warn".

He also notes a caveat before building more on this type. `LoggingLevel` is deprecated as of protocol version 2026-07-28, under SEP-2577. It has not been removed, and it remains in the MCP specification for at least twelve months.